**COM/Windows messaging in the Zoom Windows SDK**

The Zoom Windows SDK uses COM/Windows messaging for its asynchronous operations, according to the Windows message loop guide in the Zoom plugin for Claude. The guide describes four steps. First, an SDK thread receives the response from Zoom servers. Second, a Windows message is posted to the application's message queue. Third, the application must process that message with `GetMessage()` or `PeekMessage()`. Fourth, the message is dispatched, and only at that point is the callback function invoked.